Code that inspects the status of a Claude API response may also need the typed `Message` afterward. In the Anthropic Java SDK, one response object covers both needs. Prefixing the call with `withRawResponse()` produces an `HttpResponseFor<Message>`, which exposes HTTP details such as the status code. That same object can still be deserialized into a Java class instance, and the method that does so is `parse()`. Given an `AnthropicClient` named `client` and `MessageCreateParams` named `params`:

```java
HttpResponseFor<Message> message = client.messages().withRawResponse().create(params);

int statusCode = message.statusCode();

Message parsedMessage = message.parse();
```